**So Windsor.ai for Paid Media gives me the same editing options on TikTok, Bing and Amazon as it does on Google, right?**

Its Claude marketplace listing shows shorter sets of changes for those three. For TikTok Ads and Microsoft Ads (Bing), the listed changes are pausing or enabling campaigns and ad groups and setting budgets; on TikTok Ads, pausing or enabling extends to individual ads. For Amazon Ads, the plugin can pause or enable Sponsored Products campaigns and set daily budgets. Google Ads has a much longer list, including creating Search campaigns, managing keywords and setting bidding strategies. Claude asks you to confirm each change, according to the listing.